# Pull request description: move the summarizer service to `anthropic` Python SDK 1.x

**What this changes.** The service is a Poetry project that calls Claude through the `anthropic` Python SDK. This PR takes it from the 0.x line to 1.x in three commits, and each one can be reviewed alone.

**Commit 1: raise the Python floor.** Version 1.x of the SDK needs Python 3.10 or newer. The repository named 3.9 in five places: `requires-python = ">=3.9"`, a trove classifier, the CI matrix, a tox environment and the `python:3.9` base image. Dropping an interpreter version is a team decision, so it has its own commit and needs explicit approval. Rejecting it is safe for now. On Python 3.9, `pip` continues to resolve the final 0.x release, and the service keeps running on that.

**Commit 2: rewrite the requirement.** The manifest uses Poetry's compatible-release style, so the new line follows it:

```toml
anthropic = "^1.0"
```

A project in another style would write `anthropic~=1.0` for a compatible release, `anthropic>=1,<2` for a range, or `anthropic==` followed by the latest 1.x version for an exact pin. The extras `[bedrock]`, `[vertex]` and `[aiohttp]` keep their names in 1.x.

**Commit 3: regenerate the lockfile.** The lockfile was rebuilt with the tool that owns it:

```bash
poetry lock
```

The equivalents elsewhere are `uv lock`, `pip-compile` and `pipenv lock`.

**What this leaves alone.** Our data models are still on Pydantic v1, and they stay there, because SDK 1.x supports Pydantic v1 as well as v2. The only other environment items that the upgrade can touch are pins for `httpx-aiohttp`, `httpx` and `httpx2`, and this manifest has none of them.